Diego keeps a test server on his home network and develops on a Mac running macOS 15. A command that contacts the server works when he types it in his terminal. When Claude Code runs the same command in a session he left working unattended, it fails with `connect: no route to host`, and he starts suspecting his router.

The session is a background session from agent view, the research-preview screen opened with `claude agents`. On macOS 15 and later, this error can appear in a background session that lacks Local Network permission, even though the command succeeds in the terminal.

If macOS asks for permission to find devices on local networks, Diego clicks **Allow**. He then replies to that session and has it run the command again.